Scope separates the two time limits in Claude's code execution tool. A single Python cell that overruns 90 seconds in programmatic tool calling, where sandboxed code calls other tools in the request, yields an ordinary result with a non-zero `return_code` and a `detection_timeout` message. An entire tool call that runs beyond the maximum execution time is a different event, and the Claude API signals it with an error code named `execution_time_exceeded`.